When a Claude Code cloud session runs inside your network, it learns where to send model requests from Anthropic's control plane, which hands every session its API endpoint. Its credential is an Anthropic-issued, session-scoped OAuth token. This arrangement is the default inference path of a self-hosted environment (public beta, Team and Enterprise plans, off until enabled), and it leads to the Anthropic API unless the runner sends model requests to Amazon Bedrock or Google Cloud's Agent Platform.